**So I sent a customer something a while back and heard nothing, and I hate sounding pushy. Does the /draft-response skill in Anthropic's customer-support plugin have a way to nudge them?**

It has a short template for following up after silence. The message opens as a check-in that names what you sent and the date you sent it, adding that you wanted to make sure it "didn't get lost in the shuffle." A brief reminder follows, covering either what you need from the customer or what you are offering. The last part takes the pressure off: if now isn't a good time, the customer is invited to say when would be better, and you offer to reconnect then.